**Use inherited setting in Claude Tag**

**Use inherited setting** is the option under the enable switch on a Slack workspace's or channel's page in Claude Tag admin settings. Clicking it makes that workspace or channel follow its parent again. It matters because turning on **Enable Claude Tag in this workspace** or **Enable Claude Tag in this channel** routes the workspace or channel to the **New** Claude Tag version. These per-page controls exist on the Enterprise plan and in some Team organizations.